The pricing sheet for a new equipment supplier is still sitting with a colleague in procurement, and an in-house lawyer wants to keep his contract review moving without it. When a vendor's MSA (the main agreement) states no contract value, the vendor-agreement-review skill in Anthropic's commercial-legal plugin has Claude offer three options.

First, he can paste the Order Form value. This is the preferred option, and the figure is used for both routing and the memo. Second, he can say whether the deal is above or below the team's escalation threshold; the review is routed on that basis, and the memo flags that routing was assumed without an annual contract value (ACV) in hand. Third, the review can be routed conservatively to the higher approver regardless, which the skill calls "safer for a review you haven't priced."